**I thought the user profile ID was just a label. Does it matter if it changes halfway through a conversation on the Claude API?**

It matters when a `passthrough` ID is involved. That is the ID of a user profile created with `access_type` set to `passthrough`, as you would for a company that buys API access from you. If a conversation switches between that ID and any other ID, or no ID at all, the API can drop the earlier thinking blocks, which hold the reasoning from previous turns. It treats them the way it treats blocks from another account, and the answer is then produced without that reasoning.

Send the same `passthrough` ID on every request in the conversation. Setting it in one shared place, such as your gateway or API client wrapper, keeps it consistent.